Building a new paid-social campaign with the Adspirer Social Ads plugin for Claude involves approved budgets, targeting, creative, creation in a paused state, and a readback. Both the planning and the creation of such Meta and TikTok campaigns belong to one of the plugin's six skills, which is called `adspirer-social-campaign-launch`.